**Q: I assume moving the claude-cookbooks research agent from local Docker up to Modal or Kubernetes means rebuilding it with a different image and a different API for each platform. Correct?**

No. In the claude-cookbooks hosting example (`claude_agent_sdk/hosting/`), three things stay the same across the local Docker, Modal and Kubernetes tiers: the agent, the container image and the HTTP interface. Only the operational machinery around the container changes from tier to tier.

What holds this together is a single interface contract that all three tiers conform to. It defines the endpoints `GET /health` and `POST /sessions/{session_id}/messages`, the port 8000 and the environment variables that the image reads. The gateway in the Kubernetes tier routes against that same contract.